Before a book club meeting, Henrik wants to discuss a long manuscript with Claude, but the model he has selected in chat is not among the ones he has seen listed with large limits. He pays for Pro. The rule for him is a default size. When chatting with Claude on a paid plan (Pro, Max, Ultra, Team or Enterprise), the larger context windows belong to Claude Fable 5.2, 5.1 and 5, Claude Opus 5.5, 5, 4.8, 4.7 and 4.6, Claude Sonnet 5.5, 5 and 4.6, and Claude Haiku 5.5. Every other model has a 200K context window, which is the amount it can ingest in a conversation: 200K+ tokens, or about 500 pages of text or more. Henrik can compare his manuscript's page count with that estimate, and switch to a listed model if it runs longer.